**Q: I'm new to marketing and handle our newsletter and social accounts. Which numbers does the performance-report skill in Anthropic's Marketing plugin track for those two channels?**

Each channel has its own list in the skill, which is part of the knowledge-work-plugins GitHub repository. An email channel report covers emails sent, delivered and bounced, along with open rate, click-through rate, unsubscribe rate and conversion rate. A social channel report covers impressions and reach, engagement rate (likes, comments and shares), follower growth, click-through rate and top-performing posts. The skill defines impressions as the number of times content was displayed and reach as the number of unique users who saw it. Click-through rate is on both lists.